Grain prices decide much of Marta's year on the family farm, and she has taken to studying contracts for later delivery in the evenings. She asks whether the chat assistant she already uses could help her look at that market through her trading account. The Webull plugin for Claude includes futures tools, among them `get_futures_bars`, `get_futures_depth`, `get_futures_footprint` and `get_futures_instruments`. Its listing in the Claude marketplace names futures and options data among the subjects a user can ask about without leaving the chat. To try it, Marta adds the plugin through the listing's "Add to Claude" link, connects her Webull account to Claude and asks about futures data in natural conversation.